**Q: Which file formats does Claude's single-cell QC skill take?**

Two of them: .h5ad and .h5. The skill, named single-cell-rna-qc, lets Claude run quality control on single-cell RNA-seq data held in files with either extension. For those files it applies scverse best practices, performs MAD-based filtering, and generates comprehensive visualizations. Check your dataset's extension before you begin; if it ends in .h5ad or .h5, it is in a format the skill is built for. The skill itself can be set up in Claude Code or in Claude.ai.